# Two commands to move a Compose stack to the new release

A public library catalogs donated books with agents on a single Docker host. Its developer has extracted the new archive of self-hosted Claude Managed Agents, backed up the database, and wants to switch without losing anything.

On Docker Compose, the first command runs in the old Compose directory. It confirms that the new `.env` exists and then stops the old stack:

```bash
ls "<new-directory>/.env" && docker compose down
```

Adding `-v` to `docker compose down` would delete the database, so the option must stay off.

The second command builds and starts the new stack, and it waits until the server is healthy:

```bash
cd "<new-directory>" && docker compose up --build -d
```

In both, `<new-directory>` is the full path of the `compose` directory inside the new archive. The new release migrates the database before the server starts.